Developers arriving from Amazon Bedrock are used to model IDs that start with `anthropic.`, and that habit has to be dropped on Claude Platform on AWS. Although it runs through AWS infrastructure, this service is operated by Anthropic and names models exactly as the first-party Claude API does. The `model` value is the unprefixed string, for example `claude-sonnet-5-6` or `claude-opus-5-6`.